**Screen Versus Paper in the Acme Brand Reference**

The applying-brand-guidelines skill in Anthropic's claude-cookbooks repository includes REFERENCE.md, a sample set of brand rules for the invented Acme Corporation. It specifies colors and text sizes once for digital work and again for print.

| Item | Digital | Print |
|---|---|---|
| How a color is defined | Hex code, RGB values, intended usage | CMYK values, Pantone match |
| Colors listed | Seven | Two |
| Acme Blue | #0066CC; 0, 102, 204 | 100, 50, 0, 20; 2935 C |
| Acme Navy | #003366; 0, 51, 102 | 100, 50, 0, 60; 2965 C |
| Minimum body text | 14px | 11pt |
| Minimum caption text | 12px | 9pt |

Only the digital table assigns a purpose to each color. Acme Blue is for primary headers and CTAs, and Acme Navy is for body text and secondary use. Success Green (#28A745) marks positive values, Warning Amber (#FFC107) marks warnings and items needing attention, and Error Red (#DC3545) marks errors and negatives. Neutral Gray (#6C757D) is for muted text and Light Gray (#F8F9FA) for backgrounds. The print table covers Acme Blue and Acme Navy alone.

The size minimums belong to the file's accessibility standards, which also address color contrast, the difference between text and the background behind it. Unlike the font sizes, the contrast rules are stated once, with no split between print and digital. Body text needs a contrast ratio of at least 4.5:1, and large text at least 3:1. Two pairings are prescribed: text on a white background is Acme Navy (#003366), and text on a blue background is white (#FFFFFF).